A research group points Claude Code at a custom base URL, where an overloaded service sometimes takes more than five minutes to begin answering. Yusuf, their systems engineer, finds that a few requests that used to squeak through after five and a half minutes now end without a reply.

Claude Code 2.1.347 (December 14, 2026) changed the wait for a first response. On custom base URLs, gateways, Bedrock, Vertex and Foundry, it ends at 5 minutes, where earlier it ended somewhere from 5 to 6 minutes. Requests that relied on the extra time are now cut off at the 5-minute mark.

To wait longer, Yusuf raises `CLAUDE_STREAM_IDLE_TIMEOUT_MS`. The same setting is the remedy for a team behind a gateway or on any of those three cloud platforms.